Fallback credit redemption (Claude Platform, beta) lets a retry on another model redeem a token from a refusal. Its supported models, grouped by family:

- Fable: `claude-fable-5-2`, `claude-fable-5-1`, `claude-fable-5`
- Mythos: `claude-mythos-5-2`, `claude-mythos-5-1`
- Opus: `claude-opus-5-6`, `claude-opus-5-5`, `claude-opus-5`
- Sonnet: `claude-sonnet-5-6`, `claude-sonnet-5-5`

When the refusing model lacks fallback credit support, `fallback_credit_token` and `fallback_has_prefill_claim` are both `null`.